**In what order are TestDino's manual-run tools meant to be called?**

Work on manual test runs in TestDino moves from the project, to the run, to the individual case. An unknown `projectId` is resolved first with `health`. Runs are found next with `list_manual_runs`, and a single one is examined with `get_manual_run`. Run-level metadata changes follow through `create_manual_run` or `update_manual_run`. After that, `list_run_test_cases` comes before any case edit, and `update_run_test_case` finishes the sequence. This ordering is the preferred flow given by `testdino-manual-runs`, a skill of the TestDino plugin.